A spreadsheet assistant spends most of a session on small formatting questions, until the user asks it to untangle a broken forecast. Its developer, calling Claude on Amazon Bedrock, wants to change how hard the model works from that point in the same conversation.

Per-message effort, a beta feature, covers this. In an InvokeModel request on the `bedrock-runtime` endpoint, a message with `role: "system"` can set `output_config.effort`, which changes effort mid-conversation. The developer places such a message in `messages` where the change is wanted.

Two conditions must both hold:

* The request sends the `mid-conversation-output-config-2026-07-01` beta through InvokeModel.
* The model is listed for Amazon Bedrock (`bedrock-runtime`) as supporting per-message effort.

Meeting only one is not enough. A request that lacks the beta, or that names an unlisted model, can come back with a 400 error.